A team lead is choosing a training exercise for her on-call rotation. She wants a story her engineers will recognise: several alerts at once and no clear idea whether they share a cause.

Anthropic's Ship Your First Managed Agent workshop, in the anthropics/cwc-workshops repository, opens on that kind of night. Its fictional scenario begins at 2am, when three pages (on-call alerts) fire inside half an hour. Inventory is slow, checkout is slower, and cart is throwing errors. That makes three services and one on-call engineer, with no idea yet whether this is one problem or three.

The participant builds a team of agents on Claude Managed Agents that works out the answer and hands over the postmortem, the write-up of the incident.